**Q: I've done the Binder Gauntlet sample run and want to switch to our own target. I take it controls should go through before any designs?**

Yes. The guide for Binder Gauntlet, the miniprotein binder design skill in anthropics/life-sciences, says to reuse the same design brief with your construct, structures, reference panel and constraints, and to run the controls first. Controls are known binders and non-binders of the target put through the same screen. The reasoning is that a screen unable to separate your target's known partner from a shuffled sequence will not tell you much about designs.

If your known binders are antibodies, expect the screen to miss some of them. In the guide's PD-L1 back-test, a three-program screen missed the binding domains of three of the four marketed anti-PD-L1 antibodies tested.